**`metadata` and `name` on a `BetaUserProfile`**

`metadata` on a user profile returned by the Claude API (beta) is arbitrary key-value data, limited to 16 pairs with keys up to 64 characters and values up to 512 characters. `name` is the real-world name of the company or individual that the profile represents, and it is `null` until the platform supplies one. When `access_type` is `passthrough`, meaning the profile identifies a company that the platform resells Claude access to, `name` is that company's name.

```json
{
  "metadata": {},
  "name": "Example User"
}
```